While reconciling costs for a podcast show-notes service, a developer notices that an agent run limited to $1.25 finished slightly above $1.25. He suspects the limit is broken and starts writing a bug report.

The result matches how session budgets work in Claude Managed Agents (beta). A budget caps a session's list cost, meaning its consumption priced at public list rates, and his was set with `max_list_cost` of `{"amount": "125", "currency": "USD"}`, where the amount is in cents. Enforcement happens between model requests. The request that carries the total across the cap is allowed to complete, and then the session stops issuing new ones. Its final list cost can therefore land a fraction past the cap.

His reconciliation check should tolerate that small overage. If staying under a particular figure matters to him, he can set the amount somewhat below it to leave room for the last request.